A worker waiting on unpaid wages has to pay someone every time he wants a court paper explained. Utkarsh Saxena, CEO of Adalat AI, described how the nonprofit's WhatsApp helpline changes that. In his example from Anthropic's case study, Claude takes a 15-page court order written in English legal jargon and summarizes it into three clear paragraphs in Kannada or Hindi. Those paragraphs explain what was decided, what the litigant needs to do, and when the next hearing is. Saxena said this turns court records "from inaccessible legal artifacts into actionable information." He added: "For the first time, a litigant can understand their own case without depending entirely on their lawyer or a paid intermediary." Adalat AI selected Claude Sonnet 4.5 and Haiku 4.5 after evaluating multiple models.